An IT administrator at a small architecture firm gets a request from a designer who wants Claude to open and read web pages in Google Chrome. Before approving any add-on, the administrator likes to write down how it works, so his question is what mechanism lets Claude operate the browser.

The add-on is Control Chrome, an extension in the Claude plugin marketplace, and its listing answers him directly: "It uses Chrome's AppleScript API to control the browser programmatically." An API is an interface through which one program gives instructions to another. Here, the extension sends its instructions to Google Chrome through the AppleScript interface that Chrome offers. That is how Control Chrome lets Claude manage tabs, navigate, read page content and automate the browser.

In his notes, the administrator records the extension's name, Control Chrome, and its mechanism, Chrome's AppleScript API.